Two engineers at a marina-booking company disagree about a budget line. One remembers that desktop control costs "about 735 tokens," and the other remembers "about 4,500." Their berth-assignment agent runs on Claude Sonnet 4.6.

Each number belongs to a different version of the computer use tool. Claude Sonnet 4.6 supports computer use only through the beta `computer_20251124` version, so the figures for the earlier versions apply: 466–499 tokens added to the system prompt, plus about 735 input tokens for each tool definition. The 735 figure was measured with `computer_20250124`, the other earlier beta version that these numbers cover.

Neither figure describes `computer_toolset_20260801`. That toolset, with its default members, adds about 4,500 input tokens to a request, and the company would use that number only after migrating to it on a model that supports it.